**Controller versions that the `cma-sandboxes` chart works with**

`cma-sandboxes`, the Helm chart for self-hosted Claude Managed Agents sandboxes on Kubernetes, works with upstream release v1.0.1 of the Agent Sandbox controller. On GKE it works with the Agent Sandbox add-on of versions 1.35, 1.36 and 1.37. The controller creates every sandbox pod in the cluster, in every namespace, so operators should treat a new controller version as a change to the sandbox boundary.